**Session viewer components after the August 19, 2026 redesign**

The session viewer is the part of the Claude Console used to inspect a session. Its redesign on August 19, 2026 brought three components:

- a timeline minimap
- a transcript grouped by model request
- an Inspector panel

The Inspector held five kinds of information: session details and cost, raw events, per-tool statistics, mounted resources, and per-thread activity.